# Worked example: building an attendance report from Zoom events

This example traces the webhook code in the Zoom plugin's use case "Meeting Details with Event Subscription", part of the anthropics/knowledge-work-plugins repository. The code holds each meeting's state in `meetingState`, an in-memory `Map` keyed by meeting ID, and it notes that production systems should use a database.

Suppose a tracked meeting has two attendees, A and B.

1. A `meeting.participant_joined` event arrives for each. From `payload.object.participant`, the handler saves `user_id`, `user_name`, `email` and `join_time`, and marks both as `in_meeting`.
2. A leaves early. The `meeting.participant_left` handler finds A by `user_id`, stores `leave_time`, and sets A's status to `left`.
3. The meeting ends before any leave event for B has been recorded, so B has no `leave_time`.

Post-meeting processing, in the function `processMeetingRecords`, then builds the report:

```javascript
const attendanceReport = {
  meeting_id: meetingId,
  topic: state.topic,
  duration_minutes: state.duration,
  total_participants: state.participants.length,
  participants: state.participants.map(p => ({
    name: p.user_name,
    email: p.email,
    joined: p.join_time,
    left: p.leave_time || state.end_time
  }))
};
```

Here `total_participants` is 2, the length of the `participants` array. A's `left` value is A's own leave time. B's `left` value falls back to `state.end_time`, the time the meeting ended. The report also carries the meeting ID, the topic and the duration in minutes.

After logging the report as JSON, the function calls `meetingState.delete(meetingId)`, which removes the meeting from the in-memory `Map`.